**`blocked_domains` and `allowed_domains`: count, length and uniqueness**

`blocked_domains` follows the same three limits as `allowed_domains` on the `web_search` and `web_fetch` config entries of Claude Managed Agents (beta header `managed-agents-2026-04-01`):

- The list contains at least 1 and at most 64 domains.
- Every domain is 1 to 255 characters long.
- No domain is repeated inside the list.

For the uniqueness rule, `www.example.com` and `example.com` are different domains, so one list may hold the pair. The API rejects a request that breaks any of these rules.